Most Java code that calls the Claude API lets the Anthropic Java SDK pick up credentials through `AnthropicOkHttpClient.fromEnv()` and never writes a key into the program. The exception arises when one specific key has to be injected into the client. For that situation the client builder has a setter taking the key as a string, named `apiKey`. Its existence is no reason to hardcode a key.

```java
AnthropicClient client = AnthropicOkHttpClient.builder()
    .apiKey("your-api-key") // placeholder
    .build();
```